Volunteers at a pet adoption site built search by counting shared words, so "calm dog for a flat" misses a listing that says "quiet, happy in apartments". Before agreeing to replace it, the coordinator asks how a list of numbers could capture meaning.

Text embeddings are numerical representations that make semantic similarity measurable. The models that produce them rely, as generative models do, on powerful neural networks that capture and compress semantic context.

Anthropic does not supply an embedding model; Voyage AI by MongoDB is one provider that does. The quality of Voyage AI's embeddings is attributed to its researchers optimizing each component of the embedding process, including model architecture, data collection, loss functions and optimizer selection. The site would embed listings with `input_type="document"` and searches with `input_type="query"`, and it should assess several vendors before settling on one.